A team selling a coding agent for legacy desktop apps estimates session cost from the main conversation alone. Its prompts encourage the model to split work among helper agents, and real sessions on Claude Fable 5.2 cost much more than the estimate.

Those helpers are subagents: agents to which the main model delegates parts of a task. In an agentic coding product whose prompts invite delegation, Claude Fable 5.2 delegates readily, and subagents can account for a large part of what a session costs. There is no fixed amount of delegation to budget for, since it depends on the harness (the code and prompts around the model) and on the tasks.

The team should count subagent usage in its cost estimate and reread every prompt line that invites delegation. "Set expectations for subagents" in Prompting Claude Fable 5.2 covers the topic.